`code_execution_domain_allowlist_template_changed` is the update type that the Claude Compliance API uses when an organization's code execution domain allowlist template setting changes. It is found in the `updates` array of a `ClaudeOrganizationSettingsUpdated` activity from `GET /v1/compliance/activities`. Both `current_value` (after the change) and `previous_value` (before it) are one of `"custom"`, `"full_egress"`, `"package_managers"` or `"unspecified"`, or null.

```json
{
  "type": "code_execution_domain_allowlist_template_changed",
  "current_value": "package_managers",
  "previous_value": "full_egress"
}
```